A leading `/` in `subject_claim` or `groups_claim` turns the name into a JSON Pointer into nested token claims. Both fields belong to an `auth.issuers` entry, the configuration of one OpenID Connect issuer on a self-hosted Claude Managed Agents server. `subject_claim` picks the claim that identifies the caller and defaults to `sub`. `groups_claim` picks the claim that lists the caller's groups and defaults to `groups`. This example reads the groups from a `teams` claim inside an `org` claim:

```yaml
groups_claim: /org/teams
```